**Q: Does Claude on Android only describe my health numbers in text, or can I get something visual?**

You can get charts. Claude for Android displays health insights from Health Connect, Android's health data platform, as native Android charts that appear directly in your conversation. Three kinds are used:

- **Bar charts** compare activity across days or weeks.
- **Line charts** track trends over time, such as pace, heart rate or weight.
- **Progress indicators** show goals and milestones.

Tap a chart element to see more details about that data point. One request to try is "Show me how my daily step count compares week over week." Health features are in beta, limited to US users on Pro, Max and Ultra plans, and require Android 14 or later.